One confirmation is enough for a custom tool call, even across a reconnect to a Claude Managed Agents session with async tools, a beta feature. If the client allowed the call earlier and the call is among those left to answer, the remaining steps are to run the tool and send back a custom tool result. The call can look as though it needs approval again only because its `evaluated_permission` field continues to show `ask`.